`active`, `pending` and `rejected` are the three statuses an Anthropic program can have on a Claude Platform user profile, which identifies one end customer's traffic. Only `active` means the program applies. When Anthropic has nothing to report for a program, the value is `null` in place of an object. Seeing `null` everywhere is expected for a platform whose organization doesn't have programs enabled by Anthropic. These values appear under the per-program keys of the profile's `programs` field, with the status in each object's `status`.